The allowance for an unrecorded certificate authority (CA) changes what the Owner does when checking a Claude Enterprise MCP tunnel. It applies when a case for an unprinted CA holds (a lost CA, for example), a running proxy might still serve that CA, and its fingerprint isn't in your records. With all three true, the Owner revokes no certificate on the tunnel and contacts the Anthropic account team. The Owner still checks the tokens.